**Q: My agent calls one tool, feeds the output into a second, then a third. Only the final filtered output matters, yet every intermediate result lands in Claude's context. Can I avoid paying for those?**

That is the case for programmatic tool calling on the Claude API. The feature runs the tool calls from code, so the intermediate results stay out and only the filtered result enters the context. Anthropic's documentation for programmatic tool calling reports 24% fewer input tokens on agentic search benchmarks, together with a higher score. Treat that number as directional and confirm it on your own eval. The condition for using it is the one you described: chained calls whose intermediates don't matter.